**Self-improvement loops built on skills**

An agent that has been deployed can be left as it is, or it can be given a way to learn from the people who work with it. The page for the claude.com webinar "How Warp builds self improving agents on Claude" describes the first path as the usual one: most teams put an agent to work, observe it and turn to other things. It presents Warp as an example of the second path. Warp's agents, built on Claude, study how a team corrects them and rewrite their own skills, with the aim of doing better the next time.

The webinar calls this pattern a self-improvement loop, and skills sit at its center. They are the substrate, meaning the underlying layer through which an agent captures human feedback, reviews it and learns from it. In this design the thing that gets updated is the skill, and the agent does the rewriting.

Warp's PR review agent gives a concrete case. According to the webinar page, this agent refines its own review criteria over time, and the session includes developer-focused walkthroughs of how that refinement happens.

The loop also involves a choice about which feedback to act on. The webinar sets out Warp's approach to evaluating feedback signals and deciding what the agent should learn and what it should ignore. That material is listed under the heading "Frameworks you can steal" and is offered for other teams to reuse.